"Nothing personal gets folded into your practice configuration unless you type it or approve it." That assurance rests on a rule about inputs: typed answers and documents uploaded in the interview count, while the home-directory file `~/CLAUDE.md`, personal Claude history, other conversations and ambient context are off limits. Relevant details that already appear in the ongoing conversation are used only after Claude asks. The statement is part of the fresh-profile note in the litigation-legal plugin's `/cold-start-interview` skill, in Anthropic's claude-for-legal repository.